**Legora on Claude Opus 4.7**

Legora said that Claude Opus 4.7 was a step forward in reasoning for complex legal work. It named three gains: stronger consistency across long documents, better handling of nuanced instructions and improved reliability in high-stakes workflows. Describing the division of labor, Legora said Anthropic builds the underlying intelligence while Legora turns it into production-ready systems, embedding Claude into the workflows, safeguards and interfaces that lawyers use.